**One turn in the chat needs fresh information**

A long conversation consists mostly of simple follow-ups, and then the user asks something that depends on a lookup. If the assistant runs Claude Fable 5.1 at `low` effort, it may reply from memory, because at that level it is less likely than Claude Fable 5 to use its search or retrieval tool. Lifting effort for the entire conversation is not required. A mid-conversation effort change, applied only to the affected turns, is sometimes the simplest fix.